**I'm writing a startup check for our agent on the Claude API. Some models can leave a slow tool call open and some can't. Is there a flag I can read for that?**

There is. The feature is called async tools: your application answers a slow call with a `tool_result` block whose `status` is `"running"` and sends the outcome later. Only select models support it. On the Claude API, the Models API reports support per model in this field:

```
capabilities.async_tools.supported
```

Read that value for your model before sending a Messages API request, and let the startup check act on it. The check describes the Claude API. Supported models differ by platform, so don't treat the value as the answer for Amazon Bedrock or Microsoft Foundry (hosted on Azure).